**Q: The `supplier-quote-request` skill in Claude for Manufacturing already asks suppliers for their lead times, so I take it our own need dates don't go in the package?**

They do go in. Step 3 of this skill in Anthropic's plugin states the buyer's delivery requirements: the required first article date and the production schedule the part has to land against. That is separate from Step 6, where the mandated bid structure asks the supplier to quote its own lead time. Step 3 says what the buyer needs before the supplier ever responds.

Claude is told to pull the dates from open demand and planning data where available. Where neither exists, it asks directly and says that the dates were supplied rather than sourced.